**Exercises: choosing and reading latency measures for Claude workloads**

**1.** A routing service calls the Claude API to classify each incoming ticket and abandons the call when its deadline passes. Which wait should the team measure?

*Answer.* This is a machine caller with a deadline. The usual measure is the whole call, taken at a high percentile and set against that deadline.

**2.** The team's report lists p50, p90 and p99. Which requests does each describe?

*Answer.* p50 is the middle request, with half faster and half slower, and it stands for the typical wait. p90 refers to the slowest 1 in 10 requests and p99 to the slowest 1 in 100.

**3.** A second workload translates a set of articles with Claude and must be complete by publication time. Does the answer to exercise 1 carry over?

*Answer.* No. This is a job with a finish time, where the wait that usually matters is the whole job's wall-clock time, measured at production's concurrency.

**4.** To speed up the translation job, an engineer suggests a smaller model, with a lower effort level as a second option. Suppose a timed run shows both finishing sooner. Should one be applied?

*Answer.* Not on timing alone. A smaller model or lower effort can be faster and might score lower on the project's eval. Report the score and the time of each option beside those of the current setup, then let the owner of the workload choose what to apply.